A maintainer of a busy open-source project opens her tracker on Monday and suspects that half of the weekend's bug reports describe problems someone has already filed. She wants to see how another project has Claude look for repeats.

The anthropics/claude-code GitHub repository, home of the agentic coding tool Claude Code, holds a command file for this job at `.claude/commands/dedupe.md`. Its description reads "Find duplicate GitHub issues", and its opening instruction to Claude is: "Find up to 3 likely duplicate issues for a given GitHub issue."

The command therefore takes one issue as its starting point and caps the result at three candidates, which it calls likely duplicates. Five numbered steps follow, and Claude is told to follow them precisely: an eligibility check, a summary, a parallel search, a filter for false positives, and a posted comment.